A five-person trucking compliance shop in Tennessee appears in Lina Ochman's September 10, 2026 article on Anthropic's Claude SMB Tour. By her account, it lost 60% of its clients in a market downturn and then got 30 days' notice from its core software vendor. The team rebuilt the system themselves with Claude and took their fuel tax filing error rate from 7% to zero. Ochman wrote that they were set up to handle twice their old peak volume with the same five people.